**"The grass is green." is 19 characters by my count, yet Claude's citation ends at 20. Off-by-one?**

The number is right. Take the plain text document "The grass is green. The sky is blue." sent to the Claude API with citations enabled. The first sentence is cited as "The grass is green. " with the trailing space included, which makes 20 characters. In a `char_location` citation, `start_char_index` is 0-indexed and `end_char_index` is exclusive, so that sentence runs from 0 to 20. The second, "The sky is blue.", runs from 20 to 36. Python slices follow the same convention:

```python
text = "The grass is green. The sky is blue."
text[0:20]   # "The grass is green. "
text[20:36]  # "The sky is blue."
```